The analysis tool, launched in Claude.ai on October 24, 2024 to let Claude write and run JavaScript, came with example uses from Anthropic. Marketers could upload customer interactions across the full funnel, and Claude would surface opportunities to improve conversions. Sales teams could upload global sales data for country-specific performance analysis. Product managers could upload customer engagement data to help inform sprint planning and development priorities. Anthropic described the tool as building on Claude 3.5 Sonnet.